The founder of a greeting-card generator wants to know how heavy each request to Claude is. Her current method divides the character count by a guessed number, and she does not trust the result.

Guessing is unnecessary, because the response reports the exact usage for the request. In the Anthropic TypeScript SDK, the figures are on the `usage` property of the returned message, counted in tokens:

```typescript
const message = await client.messages.create({
  max_tokens: 1024,
  messages: [{ role: "user", content: "Hello, Claude" }],
  model: "claude-opus-5-6"
});
console.log(message.usage);
// { input_tokens: 25, output_tokens: 13 }
```

The object separates the two directions, with `input_tokens` for the input and `output_tokens` for the output. She can delete her estimate and record `message.usage` after each card request. The values describe that one request, so a daily total comes from adding them up in her own code.